To save a local copy of the file that helps decide which of your customers can get zero data retention (ZDR), first ask the Claude API for the newest version's ID, then request that version's file. Each of the two calls requires the `platform-efs-attestation-2026-11-05` beta, and you don't add it by hand when using the SDK or CLI. In Python, the calls are the `list` and `download` methods of `eligibility_lists`:

```python
import anthropic

client = anthropic.Anthropic()

page = client.beta.user_profiles.eligibility_lists.list(
    policy="efs_edc_20261119",
    limit=1,
)
for version in page.data:
    print(version.id)

# Pass the ID printed above
file = client.beta.user_profiles.eligibility_lists.download(
    "elst_011CZkZEw1jJdr7oATSiWoB2"
)
file.write_to_file("eligibility_list.csv")
```